**Registering a trace collector with AWS credentials**

Mei's team uses Claude Platform on AWS and has temporary AWS credentials in its shell environment. She found a command for registering an OpenTelemetry collector, but it targets `api.anthropic.com` with a bearer API key.

On Claude Platform on AWS, the beta call that creates a telemetry destination (a registered OTLP/HTTP endpoint) goes to a regional AWS host, and curl signs it with `--aws-sigv4`:

```bash
curl https://aws-external-anthropic.$AWS_REGION.api.aws/v1/organizations/telemetry_destinations \
    -H 'Content-Type: application/json' \
    -H 'anthropic-version: 2026-10-21' \
    --aws-sigv4 "aws:amz:$AWS_REGION:aws-external-anthropic" \
    --user "$AWS_ACCESS_KEY_ID:$AWS_SECRET_ACCESS_KEY" \
    -H "x-amz-security-token: $AWS_SESSION_TOKEN" \
    -H "anthropic-workspace-id: $ANTHROPIC_AWS_WORKSPACE_ID" \
    -d '{
          "endpoint_url": "https://gateway.example.com",
          "workspaces": {
            "type": "all"
          }
        }'
```

The `--user` option passes the access key ID and secret access key. Two extra headers go along: `x-amz-security-token` carries the session token, and `anthropic-workspace-id` carries the workspace ID. The JSON body is the same as on the Claude API.